**"Context-window economics" in MCP tool design**

The `build-mcp-server` skill's tool-design reference, in the `mcp-server-dev` plugin, explains that the ceiling on how many tools an MCP server should expose is not a hard protocol limit. It describes the constraint as "context-window economics": every tool schema is tokens Claude spends on every turn. As a measure of scale, the reference says thirty tools with rich schemas can eat 3–5k tokens before the conversation even starts.